Tidying up URLs, the developer of a used-bike marketplace edits the homepage of its live OAuth app from `https://www.example.com` to `https://example.com`. Soon buyers cannot log in with their Claude accounts, though the team's test users still can. She restores the `www.`, and the buyers remain locked out.

With Sign in with Claude (in beta), the homepage's hostname controls this. Adding it, removing it, or changing it on a live app limits sign-in to test users, and an edit as small as `www.` or another subdomain counts. The edit saves at once and sends the app back to review. Reverting to the old hostname doesn't lift the limit, so the buyers can return only when Anthropic approves. The way to avoid the interruption is to make the hostname final before publishing the app in the first place.